`client.files().upload()` in the Anthropic Rust SDK takes an `Upload`, the SDK's value for a file to be sent, and sends it to the Files API. The call is awaited and returns a file object. That object has an `id` field, read as `file.id`, which later messages to Claude use to reference the uploaded file.

```rust
let upload = Upload::from_path("report.pdf").await?.content_type("application/pdf");
let file = client.files().upload(upload).await?;
```